Sam wrote careful instructions for filing expenses and shipped them in his team's Claude plugin. Colleagues now say things like "I need my taxi money back from Tuesday," and Sam wants Claude to pick up his instructions in those moments. The summary line he wrote at the top reads only "Expense utilities v2."

That line is what needs work. The instructions are a plugin skill, a `SKILL.md` file under `skills/`, and Claude decides when to load a skill from its `description` field. The description should therefore be written as the situations a user would be in:

```markdown
---
name: file-expense
description: File an expense report. Use when the user mentions a receipt, reimbursement, or expense, or asks to submit spending for approval.
---
```

The new text states the task and then lists what users mention or ask for, which gives Claude concrete situations to match a request against.